**PaidSync: a Claude plugin for paid advertising accounts**

PaidSync is a plugin in the Claude marketplace that links Claude to advertising accounts the user already owns. Its developer is also called PaidSync. On the advertising side it reaches Google Ads, Meta, LinkedIn, TikTok, Microsoft Advertising and other ad accounts. It also reaches GA4, Tag Manager, Search Console and Merchant Center.

The plugin has two kinds of parts. The first is a connector, the link through which Claude gets to the user's accounts. PaidSync brings its own, the PaidSync connector, and that connector connects to mcp.paidsync.ai. The second kind is the skill, and each skill is meant for a particular sort of request. The plugin contains eleven of them:

1. a start-here guide
2. search terms cleanup
3. Meta audit
4. creative fatigue
5. campaign check
6. tracking health
7. waste across channels
8. what needs attention
9. results recap
10. budget pacing
11. competitor ads

The two parts therefore do different jobs. The connector supplies access to the ad and analytics accounts, while the skills cover the tasks a user brings to them, from checking a single campaign to looking at waste across channels.

In the marketplace, PaidSync is filed under three categories: Marketing, APIs and Finances. Its developer tier is Verified. That tier describes the developer, since Verified plugins come from developers whose identity Anthropic has verified.